An outsourced accountant who handles books for several clients is about to upload a list of address names. She wants to know how the upload reaches TRES Finance and whether anything confirms her login and organization first.

The `tres-import-contacts` skill, from the TRES Finance plugin for Claude Code, sends every GraphQL call through one route: the `execute` tool of the MCP server named **user-tres-finance**. Step 1 of its workflow, called Authenticate, comes before the file is read. It tells Claude to call `get_viewer` with no arguments. The call has two purposes: it confirms that the session is active, and it lets Claude note the name of the organization. Parsing her CSV or XLSX file is Step 2 and follows after that.